The `display` setting of the Claude API's thinking feature affects what thinking text a response shows, but none of its values returns Claude's raw thinking. Text that does appear in a thinking block is a summary of the reasoning Claude did before answering. For the rare case in which the raw thinking is needed, the route is to contact Anthropic sales at sales@anthropic.com.